After a hectic product launch, Nadia's marketing workload is back to normal. During the rush she let Claude keep going past her Max plan's limits for an extra charge, and now she wants to go back to paying only the subscription price without canceling anything.

What she turned on was usage credits, the pay-as-you-go option that lets Pro, Max, and Ultra subscribers continue at standard API rates once an included limit is fully used. She can disable usage credits at any time in Settings > Usage, the same place where she enabled them. Once they are off, she only has access to her plan's included usage, so reaching her five-hour session limit or one of her weekly limits will no longer switch her to paid credits.